**I'm writing our Ruby rotation job and rebuilding the entire `auth` hash each run, server URL and client secret included. Is a Claude Managed Agents vault credential update supposed to be that big?**

The rotation payload is smaller than the creation payload. After a token refresh, for example, the `auth` hash sent to `client.beta.vaults.credentials.update` repeats `type: "mcp_oauth"` and carries the new `access_token`, the new `expires_at` and a `refresh` hash with the new `refresh_token`. The update below does not resend `mcp_server_url`, `token_endpoint`, `client_id`, `scope` or `token_endpoint_auth`, which were given when the credential was added to the vault.

```ruby
client.beta.vaults.credentials.update(
  credential.id,
  vault_id: vault.id,
  auth: {
    type: "mcp_oauth",
    access_token: "xoxp-new-...",
    expires_at: "2026-05-15T00:00:00Z",
    refresh: {refresh_token: "xoxe-1-new-..."}
  }
)
```